Lucía, a cloud engineer at a retailer, is moving Claude Desktop on third-party (3P) from a single Google region to the `eu` multi-region. She drafts a firewall rule by dropping `eu` into the old hostname pattern and asks a colleague to check it.

That pattern applies only to single regions. With Google Cloud's Agent Platform as the inference provider, the model inference host depends on the region type:

| Region | Host |
| - | - |
| Single region | `<region>-aiplatform.googleapis.com` |
| `global` | `aiplatform.googleapis.com` |
| `eu` multi-region | `aiplatform.eu.rep.googleapis.com` |
| `us` multi-region | `aiplatform.us.rep.googleapis.com` |

Lucía therefore needs `aiplatform.eu.rep.googleapis.com` on the perimeter firewall. One setting overrides the whole table: if `inferenceVertexBaseUrl` is set, the host of that URL replaces the inference host, and that is the one to allow. The Google auth token exchange hosts, such as `oauth2.googleapis.com`, are needed as well.